No error appears when a prompt marked for caching is too short for the chosen Claude model. The Claude API handles the request normally and skips caching, because each model has a minimum cacheable prompt length. A successful response therefore doesn't prove that prompt caching took place. The check is in the response's `usage`: a value of 0 in both `cache_read_input_tokens` and `cache_creation_input_tokens` means nothing was cached, probably because of length.